The `fallbacks` setting controls server-side fallback, a beta feature on supporting platforms that retries refused requests on another model. For Claude Opus 5.6, it can be set like this:

```text
fallbacks: "default"
```

With that value, the refusal's category determines which model gets the retry, and some categories have no fallback model. Developers can instead name their own fallback models, and they can add `claude-opus-5-5` to that list.